AWS SigV4 request signing authenticates a curl call to the beta Create User Profile endpoint on Claude Platform on AWS, in place of a bearer API key. `--aws-sigv4` names the region and the service `aws-external-anthropic`, `--user` supplies the access key pair, and `x-amz-security-token` carries the session token. Anthropic's example also identifies the workspace through `anthropic-workspace-id`.

```bash
curl https://aws-external-anthropic.$AWS_REGION.api.aws/v1/user_profiles \
    -H 'Content-Type: application/json' \
    -H 'anthropic-version: 2026-10-21' \
    --aws-sigv4 "aws:amz:$AWS_REGION:aws-external-anthropic" \
    --user "$AWS_ACCESS_KEY_ID:$AWS_SECRET_ACCESS_KEY" \
    -H "x-amz-security-token: $AWS_SESSION_TOKEN" \
    -H "anthropic-workspace-id: $ANTHROPIC_AWS_WORKSPACE_ID" \
    -d '{"metadata": {}, "name": "Example User"}'
```